**Q: Context window, output cap, caching floor on Claude Fable 5.2: same as Claude Opus 5 or not?**

They match. Claude Fable 5.2 has a 1M token context window and can produce up to 128k output tokens, and a prompt needs at least 512 tokens to be cached. Any sizing you did around those three numbers for Claude Opus 5 still holds.

Two other things carry over as well. Mid-conversation system messages, meaning `role: "system"` messages placed partway through the conversation, remain supported. The restrictions that Claude Opus 5 places on prefill and on sampling parameters also apply to Claude Fable 5.2, so the switch doesn't loosen them.